A genealogy service has Claude upload scanned parish records to archive websites. Its browser was recently moved to another machine and is reached at a DevTools URL, but the Python code still uses the path checker that ships with the SDK.

That checker no longer guards anything. In the beta browser toolset of Claude's Python and TypeScript SDKs, `BetaLocalFilePolicy` (TypeScript: `BetaNodeFilePolicy`) examines paths on the filesystem of the process running the SDK. A remote browser, meaning one that shares no filesystem with that process, reads and writes its own disk. The SDK has no way to detect the move.

The service should leave `file_upload` off, which is its default. It can turn the member on once its driver, the code that operates the browser, has its own `BetaFilePolicy` that checks upload paths where the browser runs. Enabling `file_upload` also requires a `confirm` callable.